Anthropic does not control which tools plugin developers make available, and it cannot verify that they will work as intended or stay unchanged. For that reason, users are told to use plugins only from developers they trust. This caution appears on the Claude marketplace listing for Nimbus Land, the plugin for app hosting on servers in Canada.